Setting up a dashboard for the first time, a plant's data coordinator drops in exports spanning several production days and hopes the trend will not start blank. The Claude for Manufacturing plugin back-fills in this case: when the first run's exports cover several production days, that run stores a record for each, so the trend opens with history.

Full coverage has a strict test. The planning, production output and downtime exports must each hold that day, and each export's window must run past the day's end. A day only partly covered is still written, as `data_complete: false` with its gaps named. If her downtime export was cut at noon on the last day, that day fails the test and shows as a gap rather than as a low day.